To see which plugins are already on your Claude account, open claude.ai/customize/plugins/yours. To get a new one by any method, look at what claude.ai or the Claude desktop app shows you. A sidebar with a Plugins entry takes you there directly, while a sidebar with Customize needs Customize > Plugins. From Settings > Plugins, the Find and add more plugins option sits at the bottom, and an account with no plugins yet shows a Plugins link instead. All of these routes lead to the plugins page, claude.ai/customize/plugins, where every method of adding a plugin begins.